**Claude Code HIPAA settings example: status of the files**

The HIPAA settings example in the anthropics/claude-code GitHub repository, which offers sample `managed-settings.json` and `managed-mcp.json` files, opens with a warning. It calls the files "a sample that we recommend as a starting point." Two responsibilities stay with the organization that deploys them: deciding what its own environment needs, and confirming that the configuration it ends up with meets those needs.